Atlassian leaves model selection to the team building each new AI capability. According to Anthropic's case study on the company, that team writes its own evaluations, benchmarks models on quality and cost, and deploys whichever performs best. When vendors retire models, newer ones are swapped in without re-architecting. Head of AI Sherif Mansour said: "A long-term roadmap in the world of AI is probably no more than three months these days."